**Why some usage-based Claude Enterprise organizations have two seat prices**

Certain existing organizations on usage-based Claude Enterprise plans pay for two kinds of seat at different prices instead of one. That arrangement dates from before Anthropic's transition to the single Enterprise seat, and it applies only where the organization was set up with those seats at the time. A company signing a new Enterprise contract cannot get it. The two legacy seat types are named Chat and Chat + Claude Code.